# Troubleshooting a Claude Code GitLab job on Google Cloud's Agent Platform

These entries cover Claude Code for GitLab CI/CD (beta, maintained by GitLab) when the job authenticates to Agent Platform with Workload Identity Federation (WIF), which trusts the OIDC token GitLab issues to the job.

## The shell can't find `claude`

In the image `gcr.io/google.com/cloudsdktool/google-cloud-cli:slim`, `~/.local/bin` is not on PATH, and that is where the installer places the binary. Confirm that `before_script` extends PATH after installing:

```yaml
before_script:
  - apt-get update && apt-get install -y git && apt-get clean
  - curl -fsSL https://claude.ai/install.sh | bash
  - export PATH="$HOME/.local/bin:$PATH"
```

## Authentication fails

**Check the provider variable for an extra prefix.** The job's credential configuration builds its audience like this:

```json
"audience": "//iam.googleapis.com/${GCP_WORKLOAD_IDENTITY_PROVIDER}"
```

If `GCP_WORKLOAD_IDENTITY_PROVIDER` already begins with `//iam.googleapis.com/`, the prefix appears twice. Store only the resource name, in this form:

```text
projects/123456789/locations/global/workloadIdentityPools/my-pool/providers/my-provider
```

**Compare `aud` with the pool provider.** `GITLAB_OIDC_TOKEN` is minted by GitLab from the job's `id_tokens:` block. The URL below is a placeholder, so replace it with the audience you configured on the Workload Identity Pool provider, which might be your GitLab instance URL.

```yaml
id_tokens:
  GITLAB_OIDC_TOKEN:
    aud: https://gitlab.example.com
```

**Recheck the Google Cloud side.** The project must have Google Cloud's Agent Platform API turned on. WIF must be set up to trust GitLab OIDC. The service account that the job impersonates must hold Agent Platform permissions. Region and model availability also need confirming.